When a Message Batch request built with the Claude API PHP SDK goes out lacking its `custom_id` identifier, check the capitalization of the array key. One spelling passes through unchanged, so no `custom_id` reaches the request. That spelling is `customId`. Changing it to `customID`, or to `custom_id`, fixes the entry.

```php
$batch = $client->messages->batches->create(requests: [
    ['customID' => 'req-1', 'params' => [...]], // not 'customId'
]);
```